A three-person analytics consultancy has always run everything in the default Workspace of its Claude Console organization, which uses zero data retention (ZDR) on the Claude API. The Owner wants 30-day retention so that she can use Claude Fable 5.1, a Covered Model that requires it, yet she can't turn it on for the only Workspace they have.

The per-Workspace setting works only for Workspaces other than the default one, because retention for the default Workspace is managed at the organization level. With no other Workspace available, she needs to create a new one. Once it exists, she selects it in the dropdown on the **Data retention** page (platform.claude.com/settings/privacy), chooses "Standard data retention (30-day retention)", saves, and accepts the terms. Requests to the Covered Model then have to come from that new Workspace's API keys.